# Decision guide: which workspace gets this request?

Before a platform offering Enterprise Frontier Safeguards (EFS) sends a Claude API request, it has to pick a destination. Three questions, asked in order, settle the choice.

**1. Who is the request for?**
If it is for the platform's own use, send it through the platform's internal organization and attach no user profile ID. The remaining questions apply to customer requests, which carry the customer's user profile ID in the `anthropic-user-profile-id` header.

**2. Does the customer have EFS?**
If not, there are two possible destinations:

- A customer who gets zero data retention (ZDR) instead of EFS uses the workspace for ZDR traffic.
- A customer with neither EFS nor ZDR uses the workspace without EFS.

**3. Who holds the bucket?**
For an EFS customer, this answer decides the route:

- When the platform holds the customer's bucket, use the workspace with EFS on.
- When the customer holds their own bucket, use that customer's linked workspace.

**A rule about content.** Protected health information must never be sent to a workspace with EFS on. The rule concerns what the request contains, so an approved customer and a correct header don't lift it.

As an illustration, take a platform with four customers. One has EFS with a platform-held bucket, one has EFS with their own bucket, one has ZDR, and one has neither. Each of the four uses a different workspace, and the platform's own experiments take a fifth path through its internal organization.